# Troubleshooting `outputSchema` in a Rust MCP client built on rmcp

A Model Context Protocol (MCP) tool may declare an `outputSchema`, a JSON Schema describing the data it returns in `structuredContent`. The specification asks clients to check that data against the schema. The entries below apply to clients using `rmcp` 3.4, the Rust MCP SDK, and quote messages from the example client `mcp-client-rust`.

**Malformed structured data passes without complaint.**
rmcp performs no validation of tool results. The check is left to the client. The example client compiles one `jsonschema::Validator` per tool that declares a schema and runs each successful result through it.

**"Tool {name} declares an output schema but returned no structured content"**
The tool advertised a schema, the call succeeded, and `structured_content` was empty. The client's `validate_tool_output` method treats that as an error:

```rust
let Some(structured) = &result.structured_content else {
    bail!("Tool {name} declares an output schema but returned no structured content");
};
```

**"Structured content from tool {name} does not match its output schema: {error}"**
Structured content arrived, but the validator rejected it. The trailing text is the validator's own error.

```rust
if let Err(error) = validator.validate(structured) {
    bail!("Structured content from tool {name} does not match its output schema: {error}");
}
```

**A tool's array-rooted schema is not offered.**
Look at how the session was opened. rmcp's `serve` method, used alone, only ever does the legacy handshake, and under that handshake a server cannot offer features of the 2026-07-28 revision. An `outputSchema` whose root is an array, which the `get_alerts` tool uses, is one such feature. Open the session with `serve_with_lifecycle` and `ClientLifecycleMode::Auto` instead.